**I read somewhere that a stuck MCP call takes 325 seconds to error out on a self-hosted worker, so I wrote that into our runbook. We're a TypeScript shop. Is the number right for us?**

No, 325 seconds is the figure for the Python and Go SDKs. On a Claude Managed Agents (beta) self-hosted worker built with the TypeScript SDK, the backstop is the MCP SDK's default request timeout, and it fires after about a minute. At that point the hung call to the wrapped MCP server becomes an error tool result.

This applies when you have not set a timeout on the MCP client. For the runbook, write "about a minute" rather than an exact count of seconds, and name the MCP SDK's default request timeout as the mechanism, not the worker's tool call limit.